# Lecture notes: configuration that travels with an inline definition

In the Claude Messages API, a `tool_addition` block inside a `role: "system"` message can carry a full tool in a `tool_definition` object. This beta needs the `inline-tools-2026-09-15` header and a supported model such as `claude-opus-5-6`.

## 1. The starting principle

The `definition` is a `tools` entry placed somewhere else. Custom tools qualify, as do Anthropic-defined client and server tools, and each keeps its ordinary settings, `cache_control` and `defer_loading` among them. Two tools are held back during the beta. Computer use and browser use produce a 400 error when defined in a message, so they are declared in `tools` and added with a `tool_reference`.

## 2. Cache breakpoints

`cache_control` sets a prompt cache breakpoint. An inline definition offers two locations for it: the `tool_addition` block and the `definition` itself. Only one of the two may be used. Whichever is chosen, the breakpoint counts toward the request's limit like any other. A deferred definition, meaning one with `defer_loading: true`, can't carry `cache_control`.

## 3. Deferral in the `tools` array

Deferring every entry of `tools` normally earns a 400 error. The request passes only if it sends `inline-tools-2026-09-15` and `messages` holds a `tool_addition` block. Passing has a price: the first tool defined by value causes one full cache miss. One non-deferred tool in `tools` avoids both outcomes.

## 4. Beta headers accumulate

Dated tool types keep their own beta headers, and the inline header is no substitute for them. Suppose a server tool that requires a header is defined by value at turn 8. The requests for turns 9, 10 and all that follow in that conversation must send the tool's header too.